Devon is designing a wall bracket for a heavy hanging planter on his apartment balcony. Before making it, he wants some idea of where the bracket is weakest.

The "Try it" step of Claude 3D Builds, in beta since its announcement on Dec 21, 2026, offers two checks. Devon can see how his design behaves in a simulation, or he can run a stress test, which gives an early estimate of where a part might bend or break.

Anthropic attaches a warning to this: "It's an estimate, so test anything that holds weight or affects safety in real life too." A planter bracket holds weight, so the warning applies directly. Devon can use the stress test as an early look at weak points, and he should also test the physical bracket in real life.